The finance lead of a farming education charity based in a low-income country is setting a budget for eight staff members. She needs to know whether Anthropic offers a lower price for organizations in her part of the world.

It does, on two conditions: the nonprofit must be verified, and it must be in a low- or middle-income country. Anthropic launched this discount during the United Nations General Assembly in September 2026. The reduction is about 90%, and it brings standard Claude Team seats to $3 per user per month. At that rate, eight standard seats come to $24 a month. The $3 figure applies to standard Team seats. This discount is deeper than the ones that Claude for Nonprofits launched with, which went up to 75%.